# How to let Claude install Python packages in Chat (Claude Desktop on 3P)

These steps are for admins of Claude Desktop on third-party (3P), version 2.42304.0 or later. They concern advanced file analysis, the feature that lets Claude run code against Chat attachments in a local sandbox. Sandbox commands reach the hosts listed in the configuration key `allowedEgressHosts`.

**1. Public packages: list the default index.** A package manager contacts its default index, so that index's hosts belong in `allowedEgressHosts`. For pip, add both of these:

* `pypi.org`
* `files.pythonhosted.org`

A single entry can also open the sites of common package managers.

**2. Private mirror: list the host and name it in the command.** Listing the mirror's host is only half of the setup. The install command also has to point at the mirror, which pip does with `--index-url`. For a mirror at the placeholder host `mirror.example.com`:

```bash
pip install --index-url https://mirror.example.com/simple pandas
```

**3. Consider what each entry opens.** Sandbox commands run with no approval prompt by default. A command can send anything that the sandbox can read, including the conversation's attached files, to a listed host. It can also execute whatever it downloads from one. Package hosts are no different from other entries in this respect.

**4. Add a prompt if you want one.** Setting `"Bash"` to `"ask"` in `builtinToolPolicy` makes Claude ask before each sandbox command. The policy is not limited to Chat: tasks and Code sessions follow it as well.